Ordinary use of Claude Code and other native Anthropic applications by people on a Claude subscription plan has its own sign-in method. That method is meant only for purchasers of the Free, Pro, Max, Ultra, Team, and Enterprise plans, and it is OAuth authentication. Claude Code can present either OAuth tokens or API keys to Anthropic's servers, and Anthropic assigns each a different purpose.